**Questions and answers about the Ask Vazen plugin and its present-retail-data skill**

*When is the present-retail-data skill meant to be used?*
It is meant for any answer that reports sales, space, share or shopper figures. That condition comes from the skill's description in the Claude marketplace listing for Ask Vazen, the plugin that includes it.

*What does present-retail-data decide?*
The skill sets how retail figures are presented. Money, percentages, shares and counts all fall within its scope. Chart colours and chart layout do too, along with naming the origin of the data being reported.

*Is the skill the only thing in the plugin?*
No. Ask Vazen includes two components, and present-retail-data is one of them. The other is the Vazen connector.

*Which address does the Vazen connector reach?*
It connects to mcp.vazen.com.

*What is Ask Vazen for as a whole?*
The plugin provides conversational analytics on a user's Vazen retail data. Its listing names three types of data: shelf, sales and shopper.

*Which component matters for an answer that reports a share figure in a chart?*
Presentation of that answer belongs to present-retail-data, since share figures are among the cases it is meant for and chart colours and layout are among the things it covers.

*Where can Ask Vazen be found?*
Its page in the Claude marketplace is claude.com/marketplace/plugins/ask-vazen, where an "Add to Claude" link opens in a new tab.